Watching outgoing messages in a Claude Code mod means catching them just before they depart, both those sent with the SendMessage tool and those sent by a mod. The event for this is `session.send`. A hook on it finds the recipient in `e.to` and the content in `e.text`, and `e.origin.kind` holds one of two values, `model` or `plugin`. Ending the hook with `next(e)` sends the message on without modification.

```javascript
on('session.send', async ($, e, next) => {
  $.ui.toast('Sending: ' + e.text)
  return next(e)
})
```